**Q: My decider asked to see the body of a `GET`, and `srt-proxy` answered the client with a 403 `bodyless_method_body`. Why?**

That refusal is deliberate. In `srt-proxy`, the standalone proxy of Anthropic's Sandbox Runtime, the decider is the process that rules on requests, and `need_body` is how it asks for a request's body. When a `need_body` concerns a `GET`, `HEAD` or `OPTIONS` request that carries a body, the request is refused with `403` and deny code `bodyless_method_body`, and nothing is sent upstream. Carrying a body means a non-zero `Content-Length` or any chunked content.

Those three methods are judged without their body. The proxy will not show the decider an empty body and then forward the real one, so it refuses the request.